**Our customers bring their own Anthropic API keys to our Claude Agent SDK service. Could one of their sessions end up running on our credentials?**

It can. A session may use one of your credentials when the tenant's key is empty or whitespace-only, or when a credential such as `ANTHROPIC_AUTH_TOKEN` ranks higher in authentication precedence, the order that decides which credential wins. Two of the guards belong in your code. Refuse a blank key before calling `query()`, and set `ANTHROPIC_API_KEY` to the tenant's key in the `env` option. In TypeScript, place it after the spread:

```typescript
env: {
  ...process.env,
  ANTHROPIC_API_KEY: tenantKey,
}
```

In Python, put the key in the `env` dictionary. Also keep your own credentials and provider variables out of the container.